Tomás, a data engineer, connects to a Linux server whose outbound traffic has to pass through the company proxy. His SSH session in Claude Desktop opens, but his first message comes back with `The connection from <host> to the API failed`, with the server's name in place of `<host>`.

When a Linux remote machine needs a proxy or a CA certificate, this message and `Claude Code on <host> couldn’t verify the API connection’s certificate` share one remedy. The proxy and CA variables go in `~/.claude/settings.json` on the remote machine:

```json
{
  "env": {
    "HTTPS_PROXY": "http://proxy.example.com:8080",
    "NODE_EXTRA_CA_CERTS": "/etc/ssl/certs/example-ca.pem"
  }
}
```

If the file already holds other keys, Tomás keeps them and adds the variables alongside. Then he resends his message to Claude.